Noor supports a market research team that gives Claude long jobs, such as comparing dozens of supplier brochures. Claude hands parts of the work to helpers, and Noor wrote a script to save each helper's findings into a spreadsheet. The spreadsheet fills with rows, but none of them contain findings.

Her script is a `PostToolUse` hook, a hook that checks a tool's output, attached to the `Agent` tool in Claude Desktop on 3P (third-party). The helpers are subagents. In tasks, a `PostToolUse` hook on the `Agent` tool gets the subagent's start, not its report, so each row records only that a subagent began.

Noor can keep the hook if she wants a record of subagents starting in tasks. She shouldn't build anything on it that depends on reading or checking what a subagent reported, because that content isn't what the hook receives there.